`actor.email_address` and `data` are the fields that Claude Enterprise Analytics API callers read on API version `2026-10-21`. Per-user usage and cost reports return `actor.email_address` where they previously returned `actor.email`. Activity summaries return `data` where they previously returned `summaries`. The old fields no longer appear in those responses, and no error signals that they were removed.